**A tidy-up step that breaks the final turn**

A chess coaching app has Claude send games to an engine for deep analysis, and evaluations arrive several turns later. After the last evaluation lands, a cleanup routine withdraws the tools the session seems finished with, and the Messages API answers with a 400 error: `must leave the wait tool available after its last message`.

The routine withdrew the wait tool, the async tools entry named `wait`. The rule depends on what `messages` contain, not on what is still in progress. While the history holds a running result (a `tool_result` with `status: "running"`) or a late result (one that follows an earlier result of the same call), the wait tool has to be available after the last message. Ending every call doesn't lift the requirement, so the cleanup routine should skip `wait` in any conversation that carries such results.